`disable` is a skill in legal-builder-hub, the plugin in Anthropic's claude-for-legal GitHub repository that discovers and installs community legal skills. It switches off a community skill that was installed through the hub and leaves that skill's files on disk. The only argument is the name of the skill:

```
/disable [skill name]
```

Its description names three occasions for use: temporarily quieting a community skill, stopping the skill's hooks (its automatic triggers) from firing while its config is kept, and re-enabling a skill that was disabled earlier.